An upgrade that appears to catch fewer bugs does not necessarily mean a weaker model. When a code-review harness was tuned around an earlier model, its first recall numbers on a newer one might be lower, and the likely cause is the harness. Claude Opus 4.8 is a case of this. Internal evals put both its recall and its precision above prior models, and it is meaningfully better at finding bugs, so an initial drop points toward the harness setup before any capability regression.